A design-minded founder keeps exporting screens from Figma and copying paragraphs out of her team's internal docs tool, then pasting everything into a chat so Claude can compare her product with competitors. The exports go stale within a week.

Connectors in Claude Cowork address this. A connector lets Claude work directly with one of your systems, and Claude is more powerful when it does so. The rule is one connector per tool: she adds a connector for each tool she wants Claude to use. She remains in control of the permissions and access, so adding a connector is her decision about what Claude may use. For a competitive teardown, working from internal sources such as docs and Figma means her own column in the comparison matrix reflects what the team actually built and designed.